**Q: In the Brand Voice plugin, how does the discover-brand skill hand off the search, and what gets passed along?**

The skill delegates the search to an agent that shares its name, the discover-brand agent, which Claude is told to launch through the Task tool. Four inputs go with the launch: the company name (taken from settings or from user input), the enabled platforms, the search depth, and any known URLs or locations to check first. This handoff comes after Claude has confirmed the scope with the user, and the agent then carries out the discovery autonomously.